**What session deletion removes in Managed Agents**

Session deletion in Claude Managed Agents (beta) leaves independent resources untouched. Memory stores, vaults, skills, environments and agents all fall in that group, and files uploaded through the Files API are unaffected as well. Files that the session itself produced are treated differently. They are scoped to the session, so they are permanently deleted together with its filesystem.